Choosing the number that a Claude application must reach calls for some basis, and industry benchmarks, prior experiments, AI research or expert knowledge can supply it. Those four grounds for setting targets appear in a reference answer, the expected response used for grading, in the evaluation set of Anthropic's Claude Cookbook retrieval augmented generation (RAG) guide from July 2024. The targets apply to measures including precision, recall, accuracy and F1 score, which are quantitative success metrics.